**Error code reference: `ip_not_in_allowed_range` (`403`)**

Unlike the `400` codes that describe a problem with tag keys or values, `ip_not_in_allowed_range` has status `403` and describes the request's origin. The Claude Admin API's project tags endpoints (beta) return it when the request came from outside your organization's IP allowlist, the set of addresses permitted to send requests. Send the request from an allowed address.